A museum's web developer is prototyping a visitor chatbot in Python. He already has the OpenAI SDK installed and wants the smallest script that gets a reply from Claude.

Anthropic's OpenAI SDK compatibility layer accepts ordinary Chat Completions calls and is intended for this sort of test. The script below calls Claude Opus 5.6:

```python
import os

from openai import OpenAI

client = OpenAI(
    api_key=os.environ.get("ANTHROPIC_API_KEY"),
    base_url="https://api.anthropic.com/v1/",
)

response = client.chat.completions.create(
    model="claude-opus-5-6",
    messages=[
        {"role": "system", "content": "You are a helpful assistant."},
        {"role": "user", "content": "Who are you?"},
    ],
)

print(response.choices[0].message.content)
```

The `ANTHROPIC_API_KEY` environment variable holds a Developer API key from the Claude Console. The `base_url` value directs the client to the Claude API endpoint, and `model` carries the Claude model name. The reply text is found at `response.choices[0].message.content`. He can replace the two messages with museum instructions and a sample visitor question.